Priya Nair has worked as a hospital pharmacist for a long time and has never written software for a living. Browsing the Code with Claude session pages, she wants a talk aimed at people who know a field deeply and are wondering what new AI tools let them make.

The session that fits is "What happens when domain experts can finally build". It was a talk on the Builder stage, one of the event's tracks alongside the Founder stage and the workshops. The speaker was Jason Tangen of the University of Queensland, and the schedule placed the talk in the 10:00 – 10:30 slot. Its subject was what happens when deep domain knowledge meets AI-native tooling. To find it, Priya looks for that exact title in the Code with Claude listing, under the Builder stage, with Tangen's name beside it.